# Worked example: tracing a request through the MCP tunnel proxy

This example follows one request through the proxy used by MCP tunnels on Claude Platform (research preview). The proxy forwards traffic to upstream MCP servers according to its `routes` field. Domains and addresses here are placeholders.

```yaml
tunnel_domain: "tunnel.example.com"
routes:
  wiki: "http://10.0.0.12:8080"
  tickets.tunnel.example.com: "http://10.0.0.20:9000"
```

`routes` is written as key-value pairs because its type is `map[string]string`; YAML list items do not fit. Each value has a scheme, a host and a port and nothing more, which is the required `scheme://host:port` form. Appending a path would stop config load with `invalid upstream (must be scheme://host:port)`.

A request arrives for the host `wiki.tunnel.example.com` with the path and query `/mcp?x=1`.

1. The proxy tries an exact match, and no key equals the full hostname.
2. It strips the `tunnel_domain` suffix, which is the tunnel's assigned base domain, leaving `wiki`. That key matches.
3. It forwards to `http://10.0.0.12:8080` with `/mcp?x=1` untouched. The path and query played no part in selecting the route.

A request for `tickets.tunnel.example.com` is resolved at step 1. If `tunnel_domain` were empty, only that style of key would be usable, and `wiki` would have to be rewritten as its full hostname.

The server certificate that the proxy presents during inner TLS has to agree with these names. Its Subject Alternative Name must include a DNS name matching `<route>.<tunnel-domain>`, which for the first route is `wiki.tunnel.example.com`. A single wildcard, `*.tunnel.example.com`, covers both routes and any added later.